"Why is there no company-wide row?" asks a developer at a hotel group whose Python report prints access rules for a front-desk plugin and shows entries for three teams only.

The report uses the Plugins API (Claude Enterprise only; Enterprise Admin API key with `read:plugins`). `GET /v1/organizations/plugins/{plugin_id}/installation_settings` lists the settings an organization-owned plugin holds itself: one per group that has a setting, plus the plugin's own organization-wide setting. That last entry is absent while the plugin inherits its marketplace's default, so the missing row is expected.

```python
client = anthropic.Anthropic()

settings = client.organization.plugins.installation_settings.list(
    "plugin_01Hq3vX8kZcN2mB7pR4tY9wL"
)

for setting in settings:
    print(f"{setting.plugin_id}: {setting.installation_preference}")
```

The Python SDK fetches additional pages automatically. Results are ordered by `created_at` descending and can be filtered by `target_type`, either `organization` or `rbac_group`. A member-owned plugin returns `404` here.